Repositories whose rules forbid direct pushes to the default branch create a problem for CI that manages Claude API resources with `ant apply`: the job's final push of `claude-lock.json` is stopped, so the lockfile never arrives. The workflow needs to push as something the ruleset allows through. That is a GitHub App listed among the ruleset's bypass entries, whose installation token is supplied as the `token` value of `actions/checkout`.